**Searching when you don't know how many issues exist**

Flaky tests fail only some of the time, so one run of the suite may not reveal them all. The search has to continue in rounds and end when fresh rounds add nothing to the list. You can ask Claude Code for exactly that behavior:

```text
use a workflow to find flaky tests in this repo: run the suite repeatedly, record which tests fail intermittently, and stop once two rounds in a row find nothing new
```

The result is a dynamic workflow, a subagent-orchestrating script that Claude writes, in the shape known as "find issues until the list stops growing."